**Running or controlling a session away from the member's computer**

Any feature that runs a session in the cloud, or that controls a session remotely, is off once a Claude Enterprise organization applies the HIPAA configuration, which places local Claude Code and Cowork under Anthropic's Business Associate Agreement (BAA). Moving the cloud session onto your own infrastructure does not change this, because self-hosted environments are unavailable too. Members also cannot start Cowork in the cloud from the web or the Claude mobile app, use Claude Code in the mobile app, or launch Claude Code cloud sessions from the web or Claude Desktop.